Business API Inbox for WhatsApp, a Claude marketplace plugin by IniTech Software (TimelinesAI), covers a set of actions on a TimelinesAI WhatsApp Business API inbox. From Claude, a user can find the chats that need a reply. The user can then reply, send approved templates, label chats, assign chats and close chats.